At a bicycle rental company, a front-end developer named Lena gets two requests for the help page. Support staff and renters should both be able to draw on the shared screen, and only the fields she chooses should be hidden from staff.

The complete customer example in the Cobrowse get-started guide of the partner-built Zoom plugin for Claude has settings that cover both:

```javascript
const settings = {
  allowAgentAnnotation: true,
  allowCustomerAnnotation: true,
  piiMask: {
    maskType: "custom_input",
    maskCssSelectors: ".sensitive-field"
  }
};
```

`allowAgentAnnotation` lets the support agent draw, and `allowCustomerAnnotation` does the same for the customer. With `maskType: "custom_input"`, the Zoom Cobrowse SDK masks selected fields, and `maskCssSelectors` names them by CSS selector. The `.sensitive-field` selector is only a sample, so Lena would substitute one that matches her own markup before passing the object to `ZoomCobrowseSDK.init`.